A team can bring agentic coding, where an AI agent executes whole development tasks, into its current practices step by step. Testing or documentation are the kinds of specific tasks to begin with, and complete feature development follows later. Anthropic describes this gradual adoption in the FAQ of its claude.com article on the benefits of agentic coding, noting that terminal integration is how Claude Code fits into workflows that already exist.